# Annotated log: two webhook deliveries for one EFS customer

The log lines below come from an imagined platform that offers Enterprise Frontier Safeguards (EFS) on Claude Platform and has subscribed a webhook endpoint to status change events. The first delivery had this body:

```json
{
  "type": "event",
  "id": "whe_8c1d3e7a2f9b4d6e0a5c7f1b3d9e2a4c",
  "created_at": "2026-11-20T17:02:41Z",
  "data": {
    "type": "user_profile.program_status_updated",
    "user_profile_id": "uprof_011CZkZCu8hGbp5mYRQgUmz9",
    "id": "uprof_011CZkZCu8hGbp5mYRQgUmz9",
    "organization_id": "org_011CZkZBj9RsYd3wNcHvKq6t"
  }
}
```

**`routed: user_profile.program_status_updated`**
The router read the event name from `data.type`. The top-level `type` is only `"event"`, so it is no use for routing.

**`cause: not stated`**
Anthropic sends this event when a customer's EFS status might have changed. Examples include an approval, a withdrawal of approval, a feature turning `inactive`, and the platform ending EFS for the customer. The payload above contains no status that would tell these apart.

**`GET /v1/user_profiles/uprof_011CZkZCu8hGbp5mYRQgUmz9`**
To find out where the customer stands, the handler used the ID in `data.user_profile_id` to retrieve the profile and read `programs.efs` (`Programs.Efs` in the C# and Go SDKs). The value differed from the stored copy, so the handler saved it.

**`second delivery, same profile, new top-level id`**
One change can produce several events, each with a different top-level `id`. A filter that discards repeated event IDs would have let this one through as if it were a new change.

**`retrieved again: programs.efs unchanged, no action`**
This outcome is normal. An event can arrive with no visible difference in `programs.efs`. Because the handler acts on the difference between the retrieved value and the stored one, the second delivery cost one extra request and nothing else.